# Review notes on a draft tip sheet: Claude Tag in Slack group DMs

A teammate drafted five tips for using Claude Tag in Slack group DMs (direct messages among several people). Each needs a correction.

**Draft: "Claude only sees messages that mention it."**
In a group DM, Claude reads the top-level messages, mentioned or not. For a top-level post without a mention, Claude decides whether to reply. A top-level `@Claude` mention gets a reply in a thread under the message.

**Draft: "Mention Claude in every follow-up."**
That isn't needed in a thread that started with an `@Claude` mention. Replies there reach Claude without another mention.

**Draft: "Send `@Claude !mute` to silence Claude for the whole group DM."**
`!mute` works on one thread at a time, and you send it in a thread that started with an `@Claude` mention. Quieting the whole group DM is a separate request for mention-only replies, confirmed on a card that Claude posts.

**Draft: "Mention-only mode is permanent, and Claude stops reading threads."**
Both halves are wrong. After the switch, Claude still answers a mention and still reads replies in threads that began with one. To reverse it, send the request below and select **Confirm** on the new card.

```text
@Claude go back to replying here without a mention.
```

**Draft: "If a mention gets no reply and no notice, Claude chose to skip it."**
Point readers to two causes instead. If Claude isn't in the group DM, start a new one that includes it. If the workspace uses the earlier Claude in Slack, ask the admin to move it to Claude Tag.